# Worked example: which model does a Claude Code session use?

A developer runs one background session and one interactive session in Claude Code 2.1.144. The steps below trace the model choice in each, using behavior from the 2.1.143, 2.1.144 and 2.1.153 changelogs.

**Step 1.** The developer launches a background session from `claude agents` and sets a model and effort level. The session goes idle and later wakes. Both values are still in place, because 2.1.143 made background sessions preserve them after waking from idle. The session also honors `permissions.defaultMode` from settings.json; before 2.1.143, auto mode overrode that value.

**Step 2.** In the interactive session, the developer runs `/model`. On 2.1.144 this affects the current session only. Pressing `d` in the model picker would set a default for new sessions.

**Step 3.** The developer opens `/resume`, where 2.1.144 lists sessions started via `claude --bg` or agent view next to interactive ones. The background entry is marked `bg`. Once resumed, it continues on the model it had been using and ignores the `/model` choice from step 2.

**Step 4.** The interactive session was started with `--fallback-model`, and the developer sends it to the background with `/bg`. Since 2.1.143, `/bg` and `←`-detach preserve that flag, so the worker degrades to the fallback model on overload instead of hard-failing. They preserve `--allow-dangerously-skip-permissions` too, and `/bg` carries `--mcp-config`, `--settings`, `--add-dir`, `--plugin-dir` and `--strict-mcp-config` across respawn.

**After upgrading to 2.1.153.** Step 2 is reversed: `/model` saves the selection as the default for new sessions, and `s` in the picker switches models for the current session only.